Hana, a backend engineer, keeps a spreadsheet that records which coding conversation produced which merge request, so that she can find her way back when a reviewer asks questions. Keeping it current is tedious.

Claude Code records that connection itself. It links a session to a pull request when Claude creates the PR with `gh pr create` or with `glab mr create`. It also makes the link when Claude works on a PR that already exists, so the session that opened a PR isn't the only one that can be tied to it.

The link is what lets Hana find the session later. She can run `claude --from-pr 1234`, using her real PR number, to open the session picker filtered to linked sessions, or paste the PR URL into the `/resume` picker search.